**How can I tell which permission my Compliance API key is missing?**

*Getting a permissions failure from the Claude Compliance API, and I'd love not to guess which scope to ask our admin for.*

No guessing is needed. A missing-scope error has the type `permission_error`, and its message lists both the scopes on your key and the ones required:

```text
Missing required scopes. Got: ['read:compliance_activities'] Needed one of: ['read:compliance_user_data', 'read:org_audit']
```

`Got` shows that this key holds only `read:compliance_activities`. `Needed one of` shows that either `read:compliance_user_data` or `read:org_audit` would satisfy the call. Create a key carrying one of those and resend. In code, match on the status and `permission_error`, since the message might be reworded.